GitHub repositories and a Claude Team or Enterprise plan are both required for a team that wants to use Anthropic's Code Review feature. Three setups rule it out: Zero Data Retention, the HIPAA configuration and customer-managed encryption keys. These requirements and exclusions, as Anthropic stated them on December 17, 2026 in "The path to an AI-native SDLC", belong to the product that Code Review is part of, which is Claude Ship.